**Q: Yesterday I started Claude Code with `CLAUDE_CODE_PROJECT_DIR_NAME=work` and a custom `CLAUDE_CONFIG_DIR`. Today I set only the config dir. Doesn't it remember the name? How do I find yesterday's sessions?**

It doesn't carry the name over. Leave the variable out and Claude Code goes back to reading and writing the project directory whose name is derived from your working directory path. Supply the same value on every launch with that `CLAUDE_CONFIG_DIR`.

To see the interactive sessions stored under the name you chose, open the session picker with `claude --resume` and press `Ctrl+A`. A session stored under either name can be resumed by its ID:

```bash
claude --resume <session-id>
```

Custom project directory names require Claude Code v2.1.234 or later.